**Q: Real ceiling for advisor guidance is 150 words. Do I write 150 in the prompt, and do I keep re-adding the line?**

Write about 120. A word limit that you request from the advisor, the stronger model an executor consults through the Claude API's advisor tool (beta), is a soft constraint it can overshoot. Asking for roughly 80 percent of your true ceiling leaves room for that.

```text
(Advisor: please keep your guidance under 120 words. I need a focused starting point, not a comprehensive plan.)
```

Your agent framework can prefix this line to the user message once and keep it there. If an overshoot is unacceptable, set `max_tokens` on the advisor tool definition in the Messages API, which is a hard ceiling measured in tokens.